Sometimes you want to follow a Claude Managed Agents session live, seeing events on stdout one by one as they come in. Listing with `ant beta:sessions:events list` is the way to read the conversation after the agent has replied. For watching a running session, the `ant` CLI offers a streaming command, `ant beta:sessions:events stream`, which you give the session ID and the `jsonl` format:

```bash
ant beta:sessions:events stream --session-id <session_id> --format jsonl
```